**Calibrating control in an Agent Skill**

Calibrating control is the Agent Skills practice of matching how specific an instruction is to how fragile the task is. Not every part of a skill needs the same level of prescriptiveness. Parts where several approaches are valid can leave the agent freedom, and parts involving fragile operations can dictate exact steps. Most skills contain a mix of both kinds, so the author calibrates each part independently instead of choosing one level for the whole skill.